**Tracking when the Files API or Skills API was switched**

Turning the Files API or the Skills API on or off for an organization leaves a record in the Claude API's compliance activity feed (`GET /v1/compliance/activities`). The record is an entry in the `updates` list of a `ClaudeOrganizationSettingsUpdated` activity, with the state before the switch in `previous_value` and the state after it in `current_value`. Each of those is a boolean that may also be null or omitted. A Files API switch has the `type` `files_api_enabled`, and a Skills API switch has the `type` `skills_api_enabled`.